**A conversation about who can link the staff organization**

Priya administers the organization where her company's engineers and analysts use Claude. Tomas administers both that organization and the one that carries customer traffic. Their company offers Enterprise Frontier Safeguards (EFS, in beta) to its customers on Claude Platform.

**Priya:** Can our staff organization get EFS too, or is it only for customers?

**Tomas:** It can. It counts as our internal organization, meaning the separate organization for staff use of Claude, and the same EFS terms cover it. This route exists because we serve Claude to customers. A company that doesn't would use the standard EFS setup on Claude Platform.

**Priya:** Customers already have EFS, so may I link it myself?

**Tomas:** No. Whoever links has to be an admin of the customer-traffic organization and of every organization being linked to it. You administer only the internal one, so you ask someone like me, and it makes no difference that customers are already on EFS. Once I have linked it, you can set up EFS yourself in the Claude Console.

**Priya:** Could we unlink it later if we change our minds?

**Tomas:** We couldn't. The link can't be undone, and that would be equally true if we created a new internal organization. After linking, changes in the Verification Portal also require an admin of all the linked organizations, so those would come to me.

**Priya:** Is there anything to check before you do it?

**Tomas:** I need to know whether we plan to apply for the Cyber Verification Program. Linking can rule out some of its access levels, so if we do, I'll ask our Anthropic account team first.